The analyzer agent of the skill-creator plugin, defined in `agents/analyzer.md` in the anthropics/claude-plugins-official GitHub repository, works in two modes. In post-hoc analysis, it examines the skills and transcripts after a blind comparator has named output "A" or "B" the winner, and it produces improvement suggestions for the losing skill. In benchmark analysis, it reviews the results of multiple runs and surfaces patterns and anomalies. The benchmark mode does not suggest skill improvements.